The Amplitude connect form in a Claude Tag bundle opens from **What's in it**: click **Add**, select **Connector**, select **Amplitude**, leave **Paste an API key** selected, and click **Continue to Amplitude**. With **Use an API token** selected, enter the project's API key in **Claude's API key** and the secret key generated for this connector in **Claude's secret key**. **Allowed websites** is preset to `amplitude.com`; organizations in Amplitude's EU data center replace it with `analytics.eu.amplitude.com`. Click **Connect** to save.